**Who can set up cloud-routed Claude workflows on GitHub**

Installing a GitHub App and adding repository secrets call for admin access to the repository, so the person connecting Claude Code GitHub Actions to a cloud provider needs that level of access. The setup also requires the right to create identity resources in the cloud account. On Azure those resources are Microsoft Entra applications. On Google Cloud they are service accounts and Workload Identity Federation resources. On AWS they are OpenID Connect (OIDC) identity providers and IAM roles.